**`time_bucket_width` when grouping by `tags.claude_apps[<key>]` and project**

`time_bucket_width` (java, php: `timeBucketWidth`; csharp, go: `TimeBucketWidth`) must be `1d` or unset when a Claude Platform usage or cost request groups by both `tags.claude_apps[<key>]` and `claude_project_id`. Grouping by `tags.claude_apps[<key>]`, which includes chat and session tags, otherwise follows the project tag grouping limits, apart from one more difference that applies when other tags are added. A request outside the limits returns `400`. These reports are in beta under `analytics-usage-cost-2026-08-24`.

```text
group_by[]=claude_project_id&group_by[]=tags.claude_apps[cost_code]
```